**Side by side: two SPIRE trust domains registered with Anthropic**

Suppose two organizations connect SPIRE workloads to the Claude API with Workload Identity Federation. Each registers a federation issuer, the Anthropic resource that supplies the keys for validating JWT-SVIDs (SPIRE's signed identity tokens). Both begin at `platform.claude.com/keys/workload-identity` in the Claude Console, click **Connect workload** and select **Custom OIDC**. The wizard produces the issuer, a service account and a federation rule, and the Admin API takes identical values. The setups diverge on whether the OIDC Discovery Provider is reachable from the public internet.

| | Organization A: reachable | Organization B: not reachable |
|---|---|---|
| JWKS (JSON Web Key Set) mode | `discovery` | `inline` |
| `jwks` value | `{ "type": "discovery" }` | `{"type": "inline", "keys": [...]}` |
| Use of `issuer_url` | Anthropic fetches `/.well-known/openid-configuration` from it | Anthropic only compares it with the `iss` claim and never connects |
| Origin of the keys | The `jwks_uri` in the discovery document | The `keys` array that the organization fetches itself |

Organization A's issuer needs three fields:

```json
{
  "name": "spire-prod",
  "issuer_url": "https://oidc-discovery.prod.example.com",
  "jwks": { "type": "discovery" }
}
```

Organization B fetches the key set itself, for example with `curl https://oidc-discovery.prod.example.com/keys`, and copies the contents of the returned `keys` array into the issuer. That choice brings a recurring duty. SPIRE rotates JWT signing keys on the same schedule as its CA by default (`ca_ttl`, 24 hours), and the inline JWKS must be updated at each rotation. Any stale key that Organization B leaves in place remains trusted indefinitely.